Account and platform moves under preserved thinking work like a model switch, so the full history keeps going out. Preserved thinking is the Claude Platform feature that determines which thinking blocks (reasoning resent from earlier turns) a model can use. Two cautions apply. In Claude Code and the Claude Agent SDK, a conversation from another organization can get a 403 error. The API can also drop blocks from an account that isn't in good standing.